**I change my passwords fairly often and I'm tired of keeping duplicates in sync. If I use 1Password with Claude Duet, will I have to save my logins a second time inside Claude Duet and update them there too?**

No. The 1Password connector for Claude Duet uses the logins you have already saved in 1Password. You add, update or edit a password once, in 1Password, and there is no additional copy to maintain in Claude Duet. If you change the password for a site, for example, you make that edit in 1Password and have nothing further to update on the Claude Duet side.